**We generate API keys dynamically, so I figured Claude Code would be stuck with whichever key it got at startup. Was refreshing ever added?**

It was added early. Claude Code 0.2.74, released on April 18, 2025, brought support for refreshing dynamically generated API keys via `apiKeyHelper`, with a TTL (time to live) of 5 minutes. About a month later, version 0.2.117 (May 17, 2025) introduced a related environment variable, `CLAUDE_CODE_API_KEY_HELPER_TTL_MS`.

The other change in 0.2.74 concerned the Task tool: from that version, it could perform writes and run bash commands.